**Where each value in a Tres Finance ERP rule must come from**

Every value in a proposed ERP rule has to match real organization data. A wallet identifier is valid only if it appears in `wallets.txt`, and an account UUID only if it is listed in `chart_of_accounts.txt`. An `asset_class` name has to be copied with exact spelling from the verified list in `transaction_profile.txt`. Tags are limited to those in the tags section, so an organization without tags gets no tag-based rules. This requirement, headed "Only Use Data That Exists", is set by the TRES Finance plugin's tres-erp-rule-suggestions skill.